**I thought the Rate Limits API was read-only. Can it actually change limits, including our organization's?**

It can write at the workspace level only. The Set Workspace Rate Limits endpoint, part of the Claude Admin API, sets or clears a workspace's overrides for one rate limit group per call, through `POST /v1/organizations/workspaces/{workspace_id}/rate_limits/{rate_limit_id}`. Expect a change to take effect within about an hour, with the previous values enforced until then. This capability isn't available on Claude Platform on AWS.

Organization-level limits can't be modified through this API. If you need more capacity overall, you have to request higher limits. A large workspace override is no substitute, because the lower of the override and the organization's limit applies.